Ines is reviewing a colleague's pull request for an MCP authorization server. The colleague defends each rule by quoting a proposal, and Ines wants to know whether that text is what the code must obey.

The proposal is SEP-991, "Enable URL-based Client Registration using OAuth Client ID Metadata Documents". It is a Standards Track Model Context Protocol proposal created on 2025-07-07 by Paul Carleton and Aaron Parecki. Its status is Final, and it is preserved as a historical record of the design as accepted. Changes made to the protocol after finalization are not reflected in it.

Ines can read SEP-991 to understand why the design lets a client identify itself by an HTTPS URL. For the authoritative requirements, she should check the pull request against the current MCP specification and its changelog.